How long and detailed written output should be is a prompting topic at two points in the Claude Opus line. Written deliverable length, along with response length and verbosity, subagent control, self-correction, user-facing progress updates, and task scope and over-verification, separates Claude Opus 5 from prior Opus models. The detail and length of written work returns as a difference between Claude Opus 5.5 and Claude Opus 5.6, next to progress updates and research and long agent tasks. In between, tools for complex visual inputs and prompts written for thinking disabled are covered by Anthropic's "Prompting Claude Opus 5.5," measured against Opus 5.